Enabling risk detection gets agent sessions reviewed in self-hosted Claude Managed Agents, but having agents paused automatically takes one further step. A paused agent has its running sessions stopped, can't start new ones, and permanently loses the sandboxes of its sessions. If you accept those consequences, open **More actions** from the **Risk detection** page and look for the separate setting. It is labeled **Auto-pause**, and you confirm after turning it on.